Hikers wait too long for route descriptions in a trail-guide app that uses the Claude API. Its developer has had enough of general articles on speed and wants help with her own code.

The `/claude-api latency-optimize` subcommand fits. Its subject is time per completed task, and its goal is a shorter wait she can trust or a straight answer to what she asked, not a document about latency. Anything she types after the subcommand is her request: a path, a change to try, a target or a question.

```
/claude-api latency-optimize get route descriptions under 5 seconds
```

Work starts from that target, and she is not asked to state it again. A path such as `src/routes/` or a question would be picked up the same way. So would a latency request in plain words that leads to this workflow without the subcommand.